Working eval code does not need to be thrown away to produce a report on a Claude-powered app. A scoring function keeps its logic and is called through a wrapper. A runner script keeps running the app, and a small layer on top writes its results into `results.jsonl` and `traces/`, because the report depends on nothing except the shape of those outputs. In the `/claude-api build-eval` workflow that layer is called a thin adapter, and it is used instead of replacing the harness with a scaffold.